Does a fast-speed request to Claude need anything besides `speed: "fast"`? For Claude Opus 5.5, Claude Opus 5.6, Claude Fable 5.2 and Claude Mythos 5.2, no beta header is listed as required for fast mode on the platforms that support them. The answer changes when the Messages API request targets Claude Opus 5, a research preview model for fast mode: that request must carry the beta header `fast-mode-2026-02-01`. A Python request to Claude Opus 5.5 on the Claude API goes without it:

```python
client = anthropic.Anthropic()

response = client.messages.create(
    model="claude-opus-5-5",
    max_tokens=1024,
    speed="fast",
    messages=[{"role": "user", "content": "Hello"}],
)
```